A new infrastructure hire at a fitness coaching app inherits a ticket: finish retiring an Amazon S3 bucket by cutting off Anthropic's access. The bucket is off every Claude Platform workspace and the delete of its storage destination has finished, but the ticket doesn't say how to revoke access.

For customer-owned storage with Enterprise Frontier Safeguards (EFS), which is in beta, removing Anthropic's access means removing the bucket's IAM roles, using the tool that created them. The hire first finds out how the bucket was set up, then follows the matching route:

- **CloudFormation:** delete the bucket's stack.
- **Terraform:** run the removal command from the header of the bucket's Terraform file, in the folder that holds it, with the region and values used at setup.
- **The company's own tooling:** delete that bucket's IAM roles.